**Q: I keep seeing "AI Catalog" next to MCP Server Cards. Are those two names for the same thing?**

They are separate pieces with separate jobs. As described in SEP-2127, the Model Context Protocol proposal created on 2026-01-21, the AI Catalog is a decentralized, protocol-agnostic mechanism for identifying AI artifacts. An entry in a catalog can either link to an MCP Server Card or embed one.

The catalog is responsible for domain-level discovery. The Server Card is responsible for MCP-specific identity and connection details. It is the richer definition, which an MCP client can use to actually connect and start performing MCP operations. A client looks in the catalog to find cards, then reads a card to learn how to connect.